The lifecycle of a request in Claude Tag, Claude in Slack, is a five-step loop that every session in any channel follows:

1. The session starts when someone tags `@Claude` with a task that needs a working session, or a scheduled routine runs.
2. A sandbox, an isolated working environment, builds for the thread.
3. The working loop runs with the channel's access while Claude edits its checklist in place.
4. The result lands in the thread as an answer, a doc, a chart, or a pull request.
5. A quiet period follows.